**`/plan` sidebar and `ExitPlanMode` hooks in Claude Code**

`/plan` can open a sidebar in Claude Code, and when it does, Claude carries out the plan without calling `ExitPlanMode`, the tool that asks for plan approval. One condition changes this: if a hook defined in a settings file or in a plugin's `hooks/hooks.json` names `ExitPlanMode` in its matcher when the session starts, `/plan` enters plan mode instead. Anyone reviewing plans by other means, such as a skill's hook, a `*` matcher, or a permission rule on `ExitPlanMode`, should turn off the sidebar.